**Calling List Telemetry Destinations on the Claude API**

List Telemetry Destinations is reached on the Claude API at `https://api.anthropic.com/v1/organizations/telemetry_destinations`, and it returns the organization's destinations newest first. The request below authenticates with an `Authorization: Bearer` header that carries the value of `ANTHROPIC_API_KEY`. It also sends `anthropic-version: 2026-10-21`, a header that is optional for this endpoint.

```bash
curl https://api.anthropic.com/v1/organizations/telemetry_destinations \
    -H 'anthropic-version: 2026-10-21' \
    -H "Authorization: Bearer $ANTHROPIC_API_KEY"
```